`store.readiness_grace_seconds` is an option that Claude Code 2.1.282 added to the Claude apps gateway. It affects the gateway's `/readyz` readiness check: with the option, `/readyz` can keep reporting ready while Postgres is briefly unavailable. The Claude Code changelog gives a database failover as its example of the kind of short Postgres outage the option is meant to cover.